Quick write is a voice feature of Claude that the Claude changelog announced on December 17, 2026, in an entry titled "Dictate with quick write." At that date it was rolling out in beta. The feature lets a person dictate with Claude into other apps on their computer. Whatever the person says is typed at the position of the cursor in the app they are working in.